Among the behavior changes in Claude Haiku 5.5 relative to Claude Haiku 4.5, one concerns tokens and another concerns accounts. The first is that identical text counts as approximately 30 percent more tokens, the exact rise depending on content; the response is to recount prompts and revisit `max_tokens` and cost estimates. The second is that thinking blocks, the `thinking` content blocks in a response, work only in the producing account or a linked one, which matters only when stored conversations are replayed through a different account.